`setMcpPermissionModeOverride(serverName, mode)` is a method on the `Query` object that `query()` returns in the TypeScript Agent SDK (`@anthropic-ai/claude-agent-sdk`). It gives the tools of a single MCP server a permission mode that is stricter than the mode of the session as a whole. The method suits a session that skips per-action prompts but has one server whose tool calls should still be reviewed. It needs TypeScript SDK v0.3.187 or later and works only in streaming input mode.

```typescript
const q = query({ prompt: messageStream });
await q.setMcpPermissionModeOverride("github", "default");
```